`localhost:8080` is an example of a server name that Claude Sonnet 5.6 refuses when it is used with the MCP connector. The colon is an unsupported character, so the request fails with a 400 error. Names that are empty or too long fail in the same way, and the error message states the limits. A short name like `example-mcp`, which sticks to ASCII letters, digits, hyphens and underscores, needs no change.